Processing location and storage location each have their own control on Claude Platform. A developer who cares about where the model computes its answer sets that per request, or through a workspace default, and this setting is called inference geo. A developer who cares about where data rests, and where endpoint work such as image transcoding and code execution is carried out, looks to a workspace-level setting called workspace geo. Together the pair makes up the data residency feature, and neither setting depends on the other.